Lifesight's Claude Code plugin is optional. It is distributed separately from the Lifesight connector, which is the piece that links Claude to a user's Lifesight workspace and provides 22 tools for marketing measurement and budget planning. The plugin and the connector are two distinct items, and Lifesight's marketplace listing does not count the plugin among the connector's requirements.